A museum volunteer has a folder of notes about a textile exhibit and no idea how to shape them into a Tumblr post. Her drafts try to reach everyone at once and sound nothing like the museum's blog.

Her problem is planning, and the Tumblr Posts Skills - Automations.app plugin for Claude includes a planning skill named tumblr-blog-post-brief. As its marketplace listing describes it, the skill plans a Tumblr-specific post around one audience, creative purpose, blog identity, format, community context and evidence. Those six elements line up with what her drafts lack. A single audience narrows who the post addresses, blog identity ties it to the museum's voice, and evidence is the material that supports what the post says.

The skill is one of 14 Agent Skills in the plugin. She adds the plugin by choosing "Add to Claude" on its listing in the Claude marketplace on claude.com.